Ticket numbers such as `SEC-4417` name every document at a fleet-telematics company, so its developer plans to save findings on flagged Claude messages as `SEC-4417.json` in Google Cloud Storage.

That name breaks the rules of Enterprise Frontier Safeguards (beta). A response file, which reports a team's finding on a Safety Case (Anthropic's request to investigate messages), is named after the Safety Case's `id`. That ID starts with `rvc_`, and the `case_id` field inside the file has to carry the same value. The location in the Case bucket depends on the provider:

```text
Amazon S3:            review-responses/rvc_01Hq3Zt8KpWv5NcR2yLbXs7D.json
Google Cloud Storage: <organization ID>/review-responses/rvc_01Hq3Zt8KpWv5NcR2yLbXs7D.json
```

This company therefore needs its Anthropic organization ID as the first folder. A mismatch between the file name and `case_id` makes the file invalid, and Anthropic doesn't report invalid files.